**Beginner question: who decides how long Claude Opus 5 "thinks" before answering, me or the model? I never set anything.**

The model decides, and you steer it. Claude Opus 5 uses adaptive thinking, a mode in which the model chooses how much to think, guided by the effort parameter. On the Claude API, the default effort for Claude Opus 5 is `high`, so that is the value in effect when you don't supply one.

You may also run into the term extended thinking. That names a different, manual mode on earlier models, controlled with `budget_tokens`. Defaults aren't uniform across models either: Claude Opus 5.6, the current Opus model, defaults to `medium` effort.